External Storage is Anthropic's record of your bucket, and it appears in a **Test setup** message for Enterprise Frontier Safeguards (beta) on Amazon S3 that begins "Another organization's External Storage". That check fails if another Anthropic organization has used part of your setup, or if the bucket name is in use in a different AWS account. Storage destinations of a deleted organization can count too. If another organization used your AWS account, you can keep it: verify that you deployed the dialog's file for this bucket, then test again.